Special data handling on Claude in Microsoft Foundry is something you ask for, and two arrangements can be requested. For zero data retention, eligible customers can request Legacy ZDR (Legacy zero data retention), which Anthropic must approve. Where an organization handles protected health information (PHI), the matching arrangement is HIPAA readiness; Foundry counts as an eligible service provided the requirements are met. Review the data handling requirements for Foundry before you send data.